**Will file paths from my machine show up in what Claude reads when my browser driver hits an error?**

They can, since the beta browser toolset in Anthropic's Python and TypeScript SDKs doesn't hide local paths in four places: a member's error text, the line returned by an action such as `left_click`, a failed download's error, and a dismissed dialog's message. A `ToolError` raised by your URL policy, file policy, or `confirm` callable (the approval callback) likewise goes to Claude exactly as written.

The fix is on your side. Catch exceptions inside your driver's members and raise `ToolError` (throw it in TypeScript) with wording you chose, keeping local paths out of that text.